Working formulas, dropdown filters, detailed notes on each calculation and conditional formatting that marks problems are all found in the actual Excel file that Claude builds when it verifies a paper's statistics in Claude.ai. Seeing them means downloading the workbook and opening it. A user who stops at the in-chat preview gets a view of how the workbook is structured.